**`cleanupPeriodDays` set to `36500` (Claude Desktop on 3P)**

`cleanupPeriodDays` is a Claude Code managed setting that an administrator sets to `36500` for Claude Desktop on third-party (3P) users whose sessions must be kept. The value goes in the managed settings on their devices and on each SSH host or WSL distribution where they run Code sessions. It also goes in server-managed settings or a Claude apps gateway's `code` settings if their Code sessions get those. Deploy it together with the `parentSettingsBehavior` and `forceLoginOrgUUID` changes where those apply. Claude Code then keeps the conversations, checkpoints, and large tool outputs of those sessions.